A museum's audio-guide prototype sometimes falls silent before the last few words of an answer. Dmitri, the volunteer who wrote it in Python, notices that the missing words never end in a period, exclamation mark or question mark.

His code follows the Claude Cookbook's sentence-by-sentence voice pattern: Claude's streamed reply collects in `sentence_buffer`, and only text closed by punctuation goes to ElevenLabs text-to-speech. Whatever is left in the buffer when Claude's stream ends needs one more text-to-speech call, made after the streaming loop and only if the leftover text is not blank:

```python
if sentence_buffer.strip():
    audio_gen = elevenlabs_client.text_to_speech.stream(
        voice_id=VOICE_ID,
        output_format="mp3_44100_128",
        text=sentence_buffer.strip(),
        model_id="eleven_turbo_v2_5",
    )
    sentence_audio = io.BytesIO()
    for chunk in audio_gen:
        sentence_audio.write(chunk)
    audio_chunks.append(sentence_audio.getvalue())
```

`audio_chunks` is the list that holds the audio of the earlier sentences, so the trailing words play at the end.